The Engineering plugin for Claude can be used to prepare standup summaries, its marketplace listing says. The example given is "Summarize our team's recent commits and PRs into a standup update". A standup is a short team status meeting, and PRs are pull requests, so the prompt asks for recent code activity to be condensed into a status update.